**Q: My understanding is that the goal is for every MCP transport to behave identically in every respect. Is that right?**

Not quite. The Model Context Protocol (MCP) Transports Working Group separates two things in one of its success criteria. Protocol behavior that has been adopted as transport-agnostic, meaning independent of any one transport, should stay consistent across transports. Differences specific to a transport binding, the layer covering matters such as framing, delivery and connection lifecycle, may exist, but they must be explicit. They must also be validated by implementation evidence and by the conformance scenarios that apply. The group contributes transport scenarios and requirements to the Conformance Testing project, while that project's maintainers own the conformance suite.